A 20 MiB CSV offered for download through a Claude connector doesn't break the MCP server's response cap, since bytes at a target (the URL where a file is sent or fetched) aren't counted. What counts is the server's own response that returns the file, requests one from Claude, or completes an upload. Claude can refuse such a response unless it stays comfortably below 1,000,000 bytes. That figure is the response size limit for transfers under `io.modelcontextprotocol/files`, an experimental MCP extension.